Which Claude Platform model costs $2 per million input tokens and $10 per million output tokens? It is the one intended for everyday tasks, offering the best combination of speed and intelligence in the current lineup. A job using three million input tokens and one million output tokens on it would total $16. That model is Claude Sonnet 5.6, and a request names it with the ID `claude-sonnet-5-6`.